The Claude Code Analytics API is served at `https://api.anthropic.com/v1/organizations/usage_report/claude_code` and takes a date in the `starting_at` query parameter. This cURL request uses `2025-09-08` as the date, sets `anthropic-version` to `2026-10-21`, and passes a Console Admin API key, held in `$ANTHROPIC_ADMIN_KEY`, through the `x-api-key` header:

```bash
curl "https://api.anthropic.com/v1/organizations/usage_report/claude_code?starting_at=2025-09-08" \
  -H "anthropic-version: 2026-10-21" \
  -H "x-api-key: $ANTHROPIC_ADMIN_KEY"
```